**Error: `cache_control is not permitted on a turn-scoped system message`**

This Claude Messages API validation error appears when a block inside a `clear_at: "next_user_message"` system message (beta header `mid-conversation-system-clear-at-2026-08-21`) has a prompt cache breakpoint. Once cleared, the message never forms part of a cache key, so such a breakpoint could not match. Move `cache_control` to the final block of the user turn before it:

```json
[
  { "role": "user", "content": [
    { "type": "tool_result", "tool_use_id": "toolu_03", "content": "...",
      "cache_control": { "type": "ephemeral" } }
  ] },
  { "role": "system", "clear_at": "next_user_message", "content": "Request independent reads in one turn." }
]
```

Top-level automatic caching already passes over turn-scoped messages when choosing its breakpoint.